**How do I see who a plugin in our organization has been shared with, using Python?**

The Anthropic Python SDK has a `shares` resource nested under organization plugins. Pass the plugin's ID to `client.organization.plugins.shares.list(plugin_id, **params)`, and the SDK sends GET /v1/organizations/plugins/{plugin_id}/shares:

```python
shares = client.organization.plugins.shares.list(plugin_id)
```

Here `client` is your Anthropic SDK client and `plugin_id` identifies the plugin. The return type is `SyncPageCursor[PluginShare]`, a cursor-paginated page in which each item is a `PluginShare`. To find a plugin in the first place, call `client.organization.plugins.list(**params)`, which returns `SyncPageCursor[Plugin]`.